**Drafting an email to a customer whose exemption hasn't turned on**

*Support lead:* One end customer applied to Anthropic for zero data retention (ZDR), and the `data_retention_exemption` status on their Claude API user profile isn't `active`. What should I ask them, if anything?

*Reply:* Contacting them is the correct first move, because the retrieved user profile gives no reason for the status. Ask two things, in this order. First, is their application in review, declined, or still approved? Reviews can take several weeks. Second, did they link the user profile to the organization that Anthropic approved? While you wait for answers, leave their requests in your workspace with 30-day retention. Checks of your own setup come after these two questions.